Within two months of a first conversation, a project for a Fortune 100 retailer was under way. The global consumer brand had approached Anthropic about a flagship use case that was customer-facing and high priority. At a two-day on-site, day one went to requirements, and a fully functioning prototype was built with Claude overnight. Tribe AI did that work, as its CEO Jaclyn Rice Nelson recounted in Anthropic's case study on the company.